Two PDF requests can lead Claude to load different amounts of an Agent Skill, which is a directory of instructions and resources. A user who attaches an order form and asks to have it filled out prompts a bash read of `/mnt/skills/pdf/SKILL.md`, followed by `/mnt/skills/pdf/forms.md`, because the first file refers to the second. A user who wants only extracted text and a summary from the custom `pdf-processing` Skill never causes its `FORMS.md` to be read, since no form filling is involved. Loading a Skill's files only as needed is called progressive disclosure.